**A PostToolUse response that replaces `Bash` output in Claude Code**

This JSON is a response from a Claude Code `PostToolUse` hook, which runs after a tool completes. It swaps the output of a `Bash` call for `[redacted]` through `updatedToolOutput` and adds a string to Claude's context through `additionalContext`. The replacement object matches the output shape of the `Bash` tool.

```json
{
  "hookSpecificOutput": {
    "hookEventName": "PostToolUse",
    "additionalContext": "Additional information for Claude",
    "updatedToolOutput": {
      "stdout": "[redacted]",
      "stderr": "",
      "interrupted": false,
      "isImage": false
    }
  }
}
```